A contractor joins a print-on-demand shop and reuses a Terraform module that worked for earlier clients. Here the API turns down the new Slack channel, the add-on attachment and even a small instructions edit, although it let an old channel be removed.

That pattern matches a restricted compliance configuration, of which zero data retention is one example. Where such a configuration applies, the Claude Tag API refuses three kinds of request from a Terraform apply: setting up a channel, attaching a Bundle through `anthropic_beta_claude_tag_bundle_target`, and changing a setting.

Removal behaves differently. The API removes a channel even while Claude is on in it, so `enabled` should not be changed first. Removal also discards the channel's sessions and memory irreversibly. The Claude Tag API is in beta and serves Claude Enterprise organizations only.